**Q: Someone on our team began moving Claude Design projects over to claude.ai artifacts. Which Compliance API events relate to that?**

A: Look for `design_systems_migration_started` in `GET /v1/compliance/activities`. It is recorded when a member starts a migration run that publishes Claude Design projects as claude.ai artifacts, and its `project_types` field lists the types of project that the run covers. A second type applies to HIPAA organizations: `design_project_statement_accepted` means a member at such an organization was shown a statement about the move and then chose to move Claude Design projects to claude.ai artifacts. This request returns the migration starts:

```
GET /v1/compliance/activities?activity_types[]=design_systems_migration_started
```